A response from a model such as `claude-opus-5-6` may hold a `tool_use` block where the application expected JSON, because the model might call a tool before giving its answer. The JSON itself arrives in a `text` block. Inspecting each block's type is therefore required whenever a Claude API request combines `output_config.format` with `strict: true` on tools. Those settings are JSON outputs and strict tool use, the structured outputs features, and they can also be used independently.